Updating an old registry entry is usually a better follow-up than adding a new row when an already-deployed AI use case is triaged after the fact. The reason given is that such triages often turn up a superseded use case registry entry whose conditions no longer match what the company currently does. Where the result is a conditional classification, someone should confirm now that the conditions are in place instead of assuming so. This guidance belongs to the use-case-triage skill in the ai-governance-legal plugin of Anthropic's claude-for-legal repository.